A graduate student, Amara, is following a labmate's scribbled instructions for getting a Claude Code plugin from its author's GitHub repository. The install line ends in an `@` followed by a smudge, and she is about to start guessing words.

No guessing is needed. The missing word is the name of the marketplace, the author's plugin catalog, and Claude Code prints it once the marketplace has been added. In a session, Amara runs:

```
/plugin marketplace add <owner>/<repo>
```

She then reads the name from the output and types it after `@`:

```
/plugin install <plugin>@<marketplace-name>
```

The printed name is the `name` field of the marketplace's `marketplace.json`. Since this is a third-party marketplace, which Anthropic doesn't review, she should read Claude Code's "Plugin security and trust" guidance before adding it.